**A conversation about changing a busy Claude Managed Agents session**

Priya wanted three changes to a session that showed `running`: a different model, an `auto` permission policy, and web tools switched off. She asked Tomas whether one update could do it all.

Not the model, he said. Of the agent-configuration fields, only `tools` and `mcp_servers` change after creation. A different `model`, `system` or `skills` calls for `agent_with_overrides` when a session is created. Permission policies and web settings belong to `tools`, so `sessions.update()` could handle those, and revised `allowed_domains` or `blocked_domains` lists would govern the rest of the session.

She reached for the interrupt, since the session had to be `idle` first. Tomas asked whether the agent used async tools. In that case `running` can mean that the agent is merely waiting for a call, and interrupting ends that work.

Once the session was idle, she ran this Python call. It lists the session's Linear MCP server as well, because each array replaces the old one in full:

```python
client.beta.sessions.update(
    session.id,
    agent={
        "tools": [
            {
                "type": "agent_toolset_20260401",
                "default_config": {"permission_policy": {"type": "auto"}},
                "configs": [
                    {"name": "web_fetch", "enabled": False},
                    {"name": "web_search", "enabled": False},
                ],
            },
            {"type": "mcp_toolset", "mcp_server_name": "linear"},
        ],
        "mcp_servers": [{"type": "url", "name": "linear", "url": "https://mcp.linear.app/sse"}],
    },
)
```

For the model change, she created a new session with an override.